**`/phone/users` returns fewer users than we have. I suspect I'm not paging all the way through. Likely?**

Paging is the right place to look. When `/phone/users` or the Zoom Phone call list endpoints appear to miss records, the phone reference in the Zoom plugin for Claude says to always iterate `next_page_token` until it is exhausted. Keep the query filters unchanged from one page request to the next. The reference also recommends adding deduplication and page-audit logging, so that loops or repeated pages get detected while your code walks through the result set.